To change how Claude Code treats AGENTS.md, the instructions file it reads when a project has no CLAUDE.md, a user opens the configuration with the following command:

```
/config
```

The relevant place there is named Project instructions. The AGENTS.md behavior is therefore adjustable rather than fixed, and Project instructions in `/config` is where the change is made.